**Parallel Tool Calls (plugin-dev, mcp-integration)**

"Parallel Tool Calls" is a performance pattern in the tool-usage guide of the mcp-integration skill, which is part of Anthropic's plugin-dev toolkit for Claude Code. It says to call Model Context Protocol (MCP) tools in parallel when they don't depend on each other, and the guide states that Claude handles the parallel calls automatically. The results are merged once every call has finished.

```markdown
Steps:
1. Make parallel calls (Claude handles this automatically):
   - mcp__plugin_api_server__get_project
   - mcp__plugin_api_server__get_users
   - mcp__plugin_api_server__get_tags
2. Wait for all to complete
3. Combine results
```